Ten days into a billing cycle, a developer whose bedtime-story app is gaining readers switches from Claude Max to Claude Ultra. He wants to know whether his Claude Console organization gets more Claude API credits today or only next month.

An upgrade from Max to Ultra delivers prorated API credits right away. After that, $200 USD arrives each billing cycle, up from the $100 USD that Max includes.

How he subscribes affects the timing. For subscriptions through Google Play, the $200 USD credit comes later, at the latest by the next renewal. If he pays that way, he shouldn't plan the app's usage around an early arrival. The amount and expiry date of whatever has landed appear in the **Promotional credits** section of the Console Billing page, `platform.claude.com/spending/billing`.